An organization that cuts off Anthropic's use of its key shouldn't expect its Claude Platform data to be erased or earlier reads to be reversed, because neither happens. The key's coverage isn't total either, as a small set of records sits outside it. These limits apply when you revoke or disable a customer-managed key (CMEK). If you go further and delete that key, the deletion is irreversible.